Minor bugs go missing from the report, the findings that remain are more often correct, and the investigation behind them is as deep as ever. Measured on an eval, that typically reads as higher precision, and recall can drop. When a code-review harness running Claude Opus 4.8 shows this combination, the sign points to a review prompt that is too conservative, such as one containing "be conservative" or "don't nitpick."